**Sorting exercise: filing backlog tickets under Claude Managed Agents features**

A product manager has written eight tickets in everyday language. Match each one to a feature of Claude Managed Agents, then compare with the answers.

1. See past revisions of our agent.
2. Continue a session that went idle.
3. Use one networking setup more than once.
4. Give the agent both the frontend and backend repositories.
5. Retrieve the spreadsheet that the session produced.
6. Start a self-hosted worker from a shell.
7. Let a specialist agent handle one subtask.
8. Define what counts as success.

**Answers**

1. This is list-versions, one of the agent operations alongside create, update and archive.
2. Sessions have status transitions, idle and terminated semantics, and resume rules, which govern this ticket.
3. Environments hold cloud and networking config, and they have management endpoints and a reuse model.
4. The `github_repository` resource supports multi-repo mounting, and it supports token rotation too.
5. File support includes listing and downloading session outputs, together with upload, mount paths and session resources.
6. The `ant` CLI has the worker commands `ant beta:worker run` and `ant beta:worker poll`. In code, self-hosted sandboxes use `EnvironmentWorker.run`, `handle_item`, `environments.work.poller(drain)` and `beta_agent_toolset`.
7. Multi-agent orchestration covers sub-agent invocation, result handoff and composition patterns. It is a different feature from skills, which have a packaging and loading model.
8. Outcome definitions provide success criteria configuration and evaluation hooks.